**Setting sources and output styles in the Claude Agent SDK**

`settingSources` (TypeScript) and `setting_sources` (Python) govern whether the Claude Agent SDK loads output styles, the markdown files of saved instructions that change Claude's role, tone, and output format. Styles are loaded when the options include the user or the project source:

```typescript
settingSources: ['user']
// or
settingSources: ['project']
```

```python
setting_sources=["user"]
# or
setting_sources=["project"]
```